**What's the quickest route to a stored thread again once a fallback model has answered?**

Create the new thread on the fallback model. On Claude API message threads (beta), send the full conversation, including the fallback response and your next message, in a create request built this way:

- Set `model` to the `model` in the `fallback_message` entry of `usage.iterations`.
- Leave `fallbacks` out.
- Use parameters that this model accepts.
- Keep the `server-side-fallback-2026-07-01` beta header.

The API stores this thread at once, and the thread stays on the fallback model. Review your parameters instead of copying them over. The fallback attempt might have run with different settings from the ones you sent, so the API might reject values taken from your first request.